**Q: Tested Claude on my topic already. Any point in repeating it elsewhere?**

There is, if you want to go one step further. Run the same topic through a second AI tool, meaning a different model or a different platform, and compare the results with what you saw from Claude.

The question to answer is whether the errors and strengths were the same. For example, if you asked Claude to recommend trade associations or to describe a local licensing requirement, put that topic to the second tool and check its answers against what you know. Keep the subject one where you can spot mistakes immediately. This comparison is an optional stretch after your first round of testing, and it shows whether the two assistants succeed and fail in matching places.